AWS Lambda MicroVMs, GKE Agent Sandbox, Cloudflare, Vercel, and Fly.io each come with a guide for running Claude Managed Agents self-hosted sandboxes (beta), the feature that executes an agent's tools on infrastructure you control. The providers publish these guides themselves:

- AWS Lambda MicroVMs: https://docs.aws.amazon.com/lambda/latest/dg/microvms-integrations-claude-managed-agents.html
- GKE Agent Sandbox: https://github.com/GoogleCloudPlatform/kubernetes-engine-samples/tree/main/ai-ml/anthropic-agent-sandbox
- Cloudflare: https://developers.cloudflare.com/sandbox/claude-managed-agents/
- Vercel: https://vercel.com/kb/guide/run-claude-managed-agent-tools-with-vercel-sandbox
- Fly.io: https://docs.sprites.dev/integrations/claude-managed-agents/